On a legal ops manager's laptop, neither Claude in Excel nor the Office agent is available, yet the deal team still expects a spreadsheet of reviewed contracts. The Excel Output Spec of the tabular-review skill, part of the corporate-legal plugin in Anthropic's anthropics/claude-for-legal repository, covers this case: Claude is to use openpyxl instead.

The first step is to check whether openpyxl is present:

```
python3 -c "import openpyxl"
```

If it is not installed, the spec gives Claude two options. It can offer to install it:

```
pip3 install openpyxl
```

Or it can fall back to CSV output. The installation is something Claude offers, so the manager can decide. This route applies only when the Office agent path, which the spec prefers, cannot be used.